# Code review: tests for a Claude Code policy mod

A pull request adds TypeScript tests for `acme-guard`, a policy mod that refuses mods that start a process. The inline mods `runner` (calls `$.process.run`) and `reader` (its `tool.call` hook returns `{ result: 'reader answered' }`) are defined higher in the file.

```typescript
import { expect, test } from 'claude-code/testing'

test('refuses runner', { plugins: [runner] }, async ($, on) => {
  on('tool.call', () => ({ result: 'claude code answered' }))
  await $.tool.call({ tool: 'Bash', command: 'ls' })
})

test('admits reader', { plugins: [reader] }, async ($, on) => {
  on('tool.call', () => ({ result: 'claude code answered' }))
  const out = await $.tool.call({ tool: 'Bash', command: 'ls' })
  expect(out).toEqual({ result: 'claude code answered' })
})
```

**Comment 1: no tier.** Nothing calls `tier`, so `acme-guard` loads as `user`. Import `tier` and add `tier('prepend')` at the top so that the guard loads ahead of every other mod.

**Comment 2: the refusal isn't caught.** Mods load at the first call on `$`, and that call throws when the guard stops `runner`. Catch the error and check its message, which names both mods:

```typescript
let message = ''
try {
  await $.tool.call({ tool: 'Bash', command: 'ls' })
} catch (error) {
  message = error.message
}
expect(message).toMatch(/^runner: (hooks module left out|refused) by acme-guard/)
```

**Comment 3: wrong expected answer.** The `on('tool.call', ...)` line in the test body is a stub that stands in for Claude Code. An admitted `reader` answers the tool call before the call reaches that stub, and its answer is the evidence that it loaded. Keep the stub and change the assertion:

```typescript
expect(out).toEqual({ result: 'reader answered' })
```